Customers of Lucía's tile shop send photos of their old floors and ask which product in the catalog matches. She has product pictures with the shop's own names for each style, and she wants software that compares a customer photo against them. Claude's image input in the Messages API fits, through object identification from examples: reference images go into the prompt along with the target image, and Claude uses the information in them to answer questions about the target. The Claude Cookbook notebook on vision best practices (May 8, 2024) showed this with `claude-opus-5-5` set as the model, supplying three example types of pants so that Claude could name the type in a fourth picture. Lucía's developer sends the catalog photos and the customer's photo as `image` content blocks in one `user` message, plus a `text` block naming each tile style and asking which one the customer's photo shows.